**I lost the secret for one of our Claude API keys, but I have its ID. Can I fetch the secret back with the Admin API's retrieve endpoint?**

No. `GET /v1/organizations/api_keys/{api_key_id}` never returns a key's secret value. What this Admin API endpoint, called Retrieve API Key, does return is information about a single API key in your organization, looked up by its ID. It requires an Admin API key, and it is intended for programmatic key management. If you want to view or create your own API keys, go to the API keys page in the Claude Console.